**Q: Our help desk needs to know what employees will see once our domain has two identity providers. Does everybody get a picker? Is it web only?**

Only people who are offered two or more of the domain's identity providers get a choice. After entering their email address on claude.ai, platform.claude.com or admin.claude.com, they see "Choose your identity provider", with one button for each, labeled with its name. It isn't limited to the web: Claude Desktop and Claude Mobile show the same choice.

Someone who is offered only one identity provider goes straight to it. This behavior is part of split domains, where one verified domain signs in through several identity providers. The feature is in beta for parent organizations enrolled in centralized management, on Enterprise plans and Claude Platform.